A clothing size can be a number in one catalog entry and a word such as "medium" in the next. A single type does not cover both, so a model for Claude's structured outputs (replies that conform to a JSON schema) needs a field with two alternatives. The Claude Ruby SDK declares it like this:

```ruby
class Garment < Anthropic::BaseModel
  required :size, Anthropic::UnionOf[String, Float]
end
```

In the JSON schema the alternatives appear as `anyOf`. On the Ruby side, the construct that maps to it is `Anthropic::UnionOf[T1, T2]`.